Twenty is the display limit when a validation agent finds too many violations: it groups them by type and shows the top 20. Ambiguous rules lead it to document the uncertainty and request clarification, and a check with no violations ends with confirmation that validation passed. This handling is specified in Pattern 3, the validation agent template of `system-prompt-design.md`, a reference in the agent-development skill of Anthropic's plugin-dev toolkit for Claude Code plugins.